Finding a file in a remote or SSH session and opening it in the viewer became possible in the Code part of Claude Desktop on 2026-06-11. Version v1.12603.1 delivered this by extending the Files panel, which searches a session's files, to those two kinds of session. The file viewer gained a related button in that version, labeled Show in Files.